`shared/approval-gates.md` is a file in the Claude for Manufacturing plugin, which lives in the GitHub repository anthropics/claude-plugins-official. The file is shared across the whole plugin, and every skill that has a gate, a point where the skill pauses for the user's approval, follows it. The plugin's standing rule is that nothing is applied, sent, written or published without a yes. This file defines the boundary of that yes: what an approval covers and what it does not.